Tracing the claim that a habit takes 66 days to form back to its original study, comparing the Notion and Asana free plans (including guest limits) while citing both pricing pages, and finding the latest stable Python release with a quoted release date and the official announcement link are three sample requests. They are the example prompts on the Claude marketplace listing for the Parallel Search plugin.